If a summary should draw on Claude's earlier thinking while also following a custom prompt, the type of compaction matters. On models with preserved thinking, threshold compaction with custom instructions omits that thinking from what gets summarized. The Claude API feature whose summarizer sees everything, thinking included, with or without custom `instructions`, is on-demand compaction, in beta as `compact-2026-09-04`.